**`/import` in Claude Code**

`/import [codex|gemini|cursor] [--dry-run] [--yes]` brings configuration from another coding tool on your machine into Claude Code. The supported tools are OpenAI Codex, Google Gemini CLI, and Cursor, and the imported items include instruction files, MCP servers, commands, subagents, and skills. Cursor imports need v2.1.265 or later.

```
/import codex
```

The command isn't available on Amazon Bedrock, Google Cloud's Agent Platform, Microsoft Foundry, or Claude Platform on AWS, nor through a Claude apps gateway. Turning off feature-flag fetching also makes it unavailable.